Ana coordinates on-call schedules and reads her morning Slack summary on her phone. She wants it short, with no lines that only tally messages, and without notifying every colleague it names.

The example preferences file of the daily-brief quickstart (`preferences.example.md` in `anthropics/claude-quickstarts`, for a scheduled Claude Managed Agents agent) sets these rules in two sections:

```
## Length

- At most 8 lines. A count is never an item.

## Mentions

- Mention no one. Write names as plain text.
```

The brief is limited to at most 8 lines, and a count cannot be one of its items. Colleagues can still be named in the brief, but the agent is told to write their names as plain text and to mention no one. Ana can keep these two sections as written, since they match what she wants.